Preparing a contract case, counsel at a robotics company faces a pile of emails with no timeline, and she is unsure whether each required part of the claim has support. Two commands in the `litigation-legal` plugin (Anthropic's anthropics/claude-for-legal repository) address these problems:

```
/litigation-legal:chronology [slug]
/litigation-legal:claim-chart
```

The first builds or updates a chronology for the matter named by `[slug]`, working from declared document sources and uploads, tagged by significance per matter theory. The second builds or reviews an element chart, which maps a claim element by element, with gap detection. It comes in two forms: a civil element chart for any cause of action or defense, which suits her contract claim, and a patent claim chart for infringement, invalidity or review, which would apply in a patent dispute.